A team that runs Claude Managed Agents on Claude Models on Google Cloud (Anthropic managed) has to decide who may reach its agents, sessions and vaults. On that platform, where Managed Agents is in beta, the control for that decision is Google Cloud IAM. Plan access around IAM roles, and remember that each role has a whole Google Cloud project as its scope.